Customer reviews reach a hotel chain's feedback dashboard in every length, from one line to several pages. The developer guesses each prompt's size by dividing its character count by a fixed number, and the guesses are too loose to plan spending or stay under rate limits.

Token counting on the Claude API replaces that guess. It determines how many tokens a message contains before the message is sent to Claude. The dashboard passes the request it intends to send to the `messages/count_tokens` endpoint and reads back the total number of input tokens.

That number serves three purposes. The developer can manage rate limits and costs ahead of time, route short and long reviews to different models, and trim a prompt until it fits a target length. The count is an estimate, so the actual input tokens might differ by a small amount.